**Worked example: a custom role for a brand team on a Claude Enterprise plan**

An Owner wants a brand team to design with Claude, maintain design systems, produce short video pieces, and have Claude take notes in internal meetings. The features are already enabled for the organization, which is required before a custom role can grant them. The Owner opens Organization settings > Roles, adds a role, assigns the team's group to it, and sets each member's role to "Custom."

On the Capabilities tab, the Owner makes these choices:

- **Design (under Artifacts): on.** The team can create designs with Claude Design in conversations and the Artifacts tab. With it off, they could still open, comment on, and use designs shared with them.
- **Claude Design [standalone]: on.** Access to claude.ai/design comes from this separate capability, which doesn't control the in-conversation feature.
- **Design systems: on.** Members can create design systems and edit them.
- **Motion: on.** Members can make short motion pieces, which play in place and can be exported as video.
- **Claude Meetings (beta): on.** Members can add Claude to their meetings, where it takes notes, creates artifacts, and lets them delegate tasks.
- **Meetings with external guests: off.** Adding Claude to a meeting that has external guests is its own capability, and the team asked only for internal meetings.

The role editor has three further tabs to visit before saving. Permissions holds admin permissions, Connectors controls the organization's connectors, and Models sets model access.